A school district's IT developer has finished labeling claude.ai projects by department and is sketching a small web app whose only job is to show the budget office a total per department.

For Claude Enterprise, claude.ai already has that view. The labels are project tags, each a tag key (the category, such as `cost_code`) with a value (such as `CC-4410`). The spend by project or tag page, under **Organization settings** at `https://claude.ai/admin-settings/usage/projects`, shows usage and cost totals once it's grouped by the tag key.

One detail affects how the numbers read: the page's totals include tags on chats and sessions as well as tags on projects. A home-built report that leaves those out isn't adding up the same thing. The Admin API that sets project tags is in beta for eligible Claude Enterprise organizations.